To skip searching the Play Store, a person can go straight to https://play.google.com/store/apps/details?id=com.anthropic.claude and click "Install" to start downloading. That link is the listing for Claude for Android, Anthropic's Claude app for Android devices. It is the alternative to searching the store for "Claude by Anthropic," and both routes lead to the same app listing.